Noor's startup already deploys on a cloud platform, and she dislikes keeping a process alive only to check for new work. She would prefer that a sandbox start when an agent run begins.

In the `self-hosted-sandboxes/` quickstart for Claude Managed Agents, part of Anthropic's claude-quickstarts repository, the baseline design has a host process polling a work queue. Five variants start the sandbox from the `session.status_run_started` webhook instead of a poller. They run on:

- Cloudflare Containers
- a Cloudflare Worker with no container
- Daytona
- Modal
- Vercel Sandbox

All five share one agent and one environment. Noor creates them by running this command from the `webhook-demo/` folder:

```
ant apply .
```

She can then choose whichever of the five variants matches her platform.